It is 6 a.m. at a bakery-ordering app, a quiet hour with no customers chatting. The developer has just repaired the trace collector's certificate and switched the export back on, but the Claude Console still displays yesterday's TLS error.

The label may simply be old. On the Console's OpenTelemetry settings page, the **Delivery** column describes the last delivery of spans to a destination (your OTLP endpoint): **Healthy** means it succeeded, and **Failing** means it failed. Hovering over **Failing** reveals the error. After you re-enable a destination, the column can keep showing **Failing** with the old error until the next delivery takes place.

To get a fresh reading, allow about a minute for export to restart, then send a Messages API request in a workspace that the destination covers, for example from https://platform.claude.com/playground. The column can lag by up to a minute.